**Who set the cap decides the status code**

To predict how the Claude API reports exhausted spending, ask where the ceiling came from. A ceiling that you configured for an organization or a workspace surfaces as a 400 once usage reaches it. The monthly ceiling that belongs to your usage tier surfaces as `rate_limit_error` with status 429. One self-set ceiling breaks the pattern: a limit placed on the Claude Code workspace can come back as a 429 where other workspaces would produce a 400.